**If I leave server-side Auto mode checks off in Claude Desktop on 3P, nothing gets reviewed and it stays that way, right?**

Both parts need correcting. While `inferenceGatewayAutoModeServerChecks` is off, Manual shell commands in the Claude tab do go without any check. Other risky actions are still reviewed, though, by a built-in check that runs until Anthropic ends it.

Once that built-in check ends, the apps ignore the off setting for those other actions. Off will then cover only shell commands outside Auto mode. The key is deprecated for Auto mode in favor of **Allow Auto mode**, which you turn off to keep session details from your provider in Code.